**Where a span is produced decides where it is available**

Spans that Claude's SDKs emit within the application work, in beta, with all five platforms: Microsoft Foundry, Vertex AI, Amazon Bedrock, Claude Platform on AWS and the Claude API. These are OpenTelemetry SDK spans. Traces of the Messages API and Managed Agents that go to a destination are API spans, a beta limited to the Claude API and Claude Platform on AWS. An administrator adds a destination in the Console or with the Admin API, and on Claude Platform on AWS uses the Console or Amazon's gateway with SigV4 and IAM.